**Reaching the EU, US multi-region or global Vertex location from Python**

To use the EU region on Vertex through Anthropic's Python SDK, a project needs the support that shipped on 2026-04-10 in release 0.94.0. Targeting the US multi-region endpoint became possible a week earlier, on 2026-04-03, with 0.89.0. The global region endpoint is the oldest of the three: it was introduced on 2025-07-01 in 0.56.0. Of those three releases, only 0.94.0 includes all three Vertex options.